**Decision guide: stopping, resetting, and checking work in the Python Agent SDK**

Several mechanisms in the Python Agent SDK end or inspect work. Some are methods on `ClaudeSDKClient`, the class that keeps a session across several exchanges, and others are built-in tools.

**Stop the current task.** Call `await client.interrupt()`. Interrupts are supported on `ClaudeSDKClient` and not on the standalone `query()` function.

**Start over with a clean context.** Disconnect and reconnect the same client. The result is a fresh session with the previous context cleared.

```python
await client.disconnect()
await client.connect()
```

**End the conversation.** Call `await client.disconnect()` and don't reconnect.

**Stop a background task.** The built-in `TaskStop` tool does this. It identifies its target through the `task_id` input (`str | None`). The older `shell_id` input is deprecated, and `task_id` replaces it. The output describes what happened:

| Field | Type | Meaning |
| :- | :- | :- |
| `message` | `str` | Status message about the operation |
| `task_id` | `str` | ID of the task that was stopped |
| `task_type` | `str` | Type of the task that was stopped |
| `command` | `str \| None` | Command or description of the stopped task |

**See what a background task produced.** Claude opens the task's output file with the `Read` tool. A dedicated tool named `TaskOutput`, also reachable under the alias `BashOutput`, used to return output from running or completed background tasks, but it was removed in Claude Code v2.1.277.